**Q: Will the Claude API reject my request if the part I mark for caching is too small?**

It won't, and that is what makes the situation easy to overlook. Each Claude model has a minimum cacheable prefix, and a prefix below that length simply isn't cached, even with a `cache_control` marker on it. There is no error. The only sign is `cache_creation_input_tokens: 0`.

The threshold depends on the model. It is 512 tokens on Claude Opus 5, 1024 on Opus 4.8, 2048 on Opus 4.7 and 4096 on Haiku 4.5, for example. When a marked prompt shows zero cache-creation tokens, compare the length of the prefix against the minimum for the model you are calling.